Product availability rose from 78% to 93% in two weeks through supply chain planning, and confirmations of inbound deliveries went from 52% to 90% with daily coverage of every supplier. Two other measures fell: promotional setup by 65-70% and the chasing involved in supplier onboarding by 50-70%. Anthropic's case study on Duvo reports these results for workflows that Duvo's agents run at Rohlik Group.